**Keeping the cache alive through a long build**

A coding agent on the Claude Messages API starts firmware builds through async tools. Claude calls the wait tool, the build runs for a long time, and by the time the result is sent the prompt cache holding the repository context is gone.

Cached content has a lifetime, and a wait that runs longer than that lifetime loses the cache. The developer can preserve it by pre-warming during the wait. Before the cache expires, the app takes the previous request, which is the one Claude answered with the wait call, and sends it again with this setting:

```json
{"max_tokens": 0}
```

The request is otherwise the one already sent. Some kinds of request can't use `max_tokens: 0`, so the developer should confirm that the agent's request is eligible under the cache pre-warming rules before depending on this technique.